**Can Claude actually contact a lead through Supersei, or does it only update records?**

It can contact leads. The Supersei CRM connector lets Claude place a call from your CRM number and then log the outcome of that call. Claude can also send a lead a WhatsApp message or an email, and it can reply in the shared inbox. For scheduling, it can book a meeting or move an existing one. The connector covers reading as well: Claude can pull up reports, forecasts and your own numbers for the day. Supersei's marketplace listing adds that single sends and bookings display the exact text or slot first.